**Why Cowork's Auto mode stopped a tool call**

A tool call checked by the classifier in Cowork's Auto mode (**Automatically approve**) can be stopped in three ways. If the check can't run or can't finish, as when the request to the classifier fails, Cowork denies the call and logs `"unavailable"`. A check that runs without a usable verdict also leads to denial, logged as `"no_verdict"`. A classifier block is logged as `"block"`, which a check failing partway through can produce too. Approval is `"allow"`. These are the four values of `classifier_verdict` on the `tool_decision` OpenTelemetry event, sent by Claude Desktop 3.1623.0 and later for Team and Enterprise monitoring.